**Fields of a PDF citation from Claude**

A PDF citation is the reference Claude returns when the citations feature is enabled on a PDF document, for example on Google Cloud's Vertex AI. Each one contains five fields:

- `cited_text`: the exact text referenced
- `document_index`: which document, if several were provided
- `document_title`: the title the developer assigned
- `start_page_number`: where the cited text begins
- `end_page_number`: where the cited text ends